**Running `claude` opens the Desktop app instead of the CLI**

On Windows, you might type `claude` expecting the Claude Code command-line interface and see the Desktop application launch. The cause is a PATH conflict: a `Claude.exe` in the `WindowsApps` directory is found ahead of the CLI. That file may have been registered by an older installation of Claude Desktop. The remedy lies on the Desktop side, so update Claude Desktop to the newest version to resolve it.